The skill `sc-content-investment-brief` is included in Search Console Skills, a Claude marketplace plugin made by Automations.app. Its listed function is to build an editorial investment queue. Four things go into that queue according to the description: Search Console opportunity evidence, business relevance, effort and measurable acceptance criteria. It is one of the plugin's 12 skills for search engine optimization operations.